**Familiar Vim keys in the Claude Code prompt**

Moving around a prompt with `hjkl`, selecting text with `v` or `V`, and applying `d`, `c` or `y` to text objects are all possible while writing a prompt in Claude Code. These keys belong to a partial set of NORMAL-mode and VISUAL-mode motions and operators, so not every Vim motion or operator is covered. The feature that provides them is Claude Code's Vim mode, enabled through `/config` → Editor mode.